A quoting coordinator has two open requests. One buyer replied after four days with the missing material details, and the other has gone silent. She needs to know what happens to each.

Under the `rfq-to-quote` skill in the Claude for Manufacturing plugin, the reply re-enters the chain at step 2, where the request is extracted into the intake form, and not at step 5. The gaps register, the running list of what is still unknown, then shrinks, and step 5 re-scores the provisional bid/no-bid. Late answers continue the existing chain without starting a new one.

The silent inquiry is marked stale. It is never cancelled and never declined. The stale clock starts when the estimator says the questions were sent, at which point the skill records `questions_sent_at` and `_by`, and adds Gate 1 to `gates_passed`.